Recruiters looking for candidates could use natural language queries in place of rigid filters: that was the idea behind a feature that Braintrust, an AI-powered recruiting platform using Claude, was building when Anthropic wrote its case study of the company. The feature, described then as in development, is named Semantic Search.